`bearer` is one of the authentication types for a Claude Tag Bundle credential, the secret that a Bundle holds for an outside service. A credential of this type sends fixed headers, and each one replaces a header of the same name that the session sent. In the Claude API's beta Update Bundle Credential endpoint, the request object is `BetaClaudeTagBundleCredentialBearerAuthParam`, and an `auth` object of this type replaces the whole existing one.